**List permissions on Amazon Bedrock are fine and I can see the new model there, yet our self-hosted Claude Managed Agents server still says `model is not supported` when I save an agent. What else is left?**

Compare the IDs. With `inference.provider` set to `bedrock`, the server can fail to find a model newer than its release when Amazon Bedrock lists that model under another ID. One example is a model that has no inference profile whose ID starts with the `model_id_prefix` you configured on the server.

The fix is to map the model ID, so that the Claude API ID your agent names corresponds to the ID that Amazon Bedrock lists. Restart your servers after changing the settings.